Seeing how Claude Haiku 4.5, Claude Sonnet 5 and Claude Opus 5 differ on one prompt requires holding everything else constant. Each request carries the same message and the same `max_tokens` of 300, so the model is the only thing that varies. In Python, a loop over the model IDs does this with `client.messages.create`, given an existing Claude API `client` and a `prompt` string:

```python
for model in ["claude-haiku-4-5", "claude-sonnet-5", "claude-opus-5"]:
    response = client.messages.create(
        model=model,
        max_tokens=300,
        messages=[{"role": "user", "content": prompt}],
    )
    print(model, response.usage)
```

Printing `response.usage` shows three sets of token numbers to compare.